**Q: How do I submit a batch with the Anthropic Python SDK, and how do I tell the results apart afterward?**

Call `client.messages.batches.create(requests=[...])`. Each entry in the list has a `custom_id`, your own identifier such as a claim ID, and a `params` object holding the message parameters, such as `model`. This example is trimmed from the Claude Cookbook's cost-optimization guide (August 9, 2026), where `SONNET` is the model constant and `casefile(c)` builds the prompt text:

```python
batch = client.messages.batches.create(
    requests=[
        {
            "custom_id": c["id"],
            "params": {
                "model": SONNET,
                "max_tokens": 16_000,
                "messages": [{"role": "user", "content": casefile(c)}],
            },
        }
        for c in EVAL_CLAIMS
    ]
)
```

Each result from `client.messages.batches.results(batch.id)` carries its `custom_id`, which matches it to the request.